"Team workflows" is the second level on the four-level AI maturity curve in Anthropic's guide "The AI Investment Firm". Here the team's expertise is written as skills and plugins that everyone runs. Moving up takes three actions by the firm: it connects Claude to the team's systems, it records baselines, and it builds evals (evaluations) from the team's real work.